**We used to have this connector, took it out a while ago, and now I'm getting a 400 with `connector_previously_removed`. Am I right that my script can't bring it back?**

You're right. In the beta Connectors API on the Claude Platform, `connector_previously_removed` (HTTP status 400) means your organization enabled this connector earlier and has since removed it. Only an owner working in claude.ai can enable it again. When the owner does so, that action also approves the Connector Request. The error's details object is `BetaConnectorPreviouslyRemovedErrorDetails`, which carries `error_code: "connector_previously_removed"`.